A researcher's Go script prints the last message of each run as Claude's answer. One day the output is a summary of the conversation, not an answer.

The cause is timing. She uses the Anthropic Go SDK's tool runner with the `compact-2026-09-04` beta in `Betas`, and calls `CompactBeforeNextTurn()` to schedule compaction, which replaces the message history with a summary. When that call lands on the last turn, the runner compacts and then stops, so the final message of the run is the compaction response. She can recognize it by its `StopReason`, which is `compaction`.

The opposite edge also has a rule. If she loads a long saved history and calls `CompactBeforeNextTurn()` before the first turn, the compaction is the first request sent. The exception is a runner that starts by resuming a stopped turn.